`jsonSchemaOutputFormat()` in the Claude TypeScript SDK performs no validation of the response. The helper hands a plain JSON schema to `client.messages.parse()` for structured outputs, the Claude API feature that makes a response follow a schema. Some constraints, `minimum` among them, are not supported by the API, and this helper does not catch a response that violates them. That sets it apart from `zodOutputFormat()`, the Zod-based helper, which does validate the response.